A reviewer at a garden-layout app posted a safety review response full of typos, and an engineer overwrote it with a clean copy in the company's S3 bucket. The old text still turns up in the object's history.

That is expected with customer-owned storage on Amazon S3 in Enterprise Frontier Safeguards (beta). A Safety Case file or team response that expires, gets replaced, or gets deleted remains as an earlier version for the same number of days again as `ReviewExpiryDays` (in Terraform, `review_expiry_days`), the setting that controls when those files expire. At the default, that means another 2,555 days. Summaries are the exception, staying at most 3 days as earlier versions.

An ordinary delete would therefore leave the file behind as well. To remove a file at once, the engineer has to delete all its versions.